**Sharing persona findings with executives**

An executive team can get the conclusions of persona research to read on its own schedule, with no need to click through an interactive visualization. Once Claude has built a customer persona artifact, the same conversation can continue with a prompt such as: "Create a written report from your analysis that I can share with our executive team." Asking it to include behavioral segments, each segment's needs, journey friction points and product roadmap recommendations gives Claude the outline for a narrative report suited to distribution.